**A new gateway hint header for setups with hints turned on**

Where managed settings contain `CLAUDE_CODE_GATEWAY_HINT_HEADERS=1`, version 2.1.327 of Claude Code sends one more header among the gateway hint headers. Managed settings that set the variable before this release are included, so the header goes out there too. The added header is named:

```
x-claude-code-managed-settings-checksum
```